A support bot for home routers walks customers through long troubleshooting sessions. When old history gets summarized mid-session, the developer wants the last few messages, with their exact error text, put back before Claude answers.

Threshold compaction in the Claude Messages API (beta, header `compact-2026-01-12`) normally writes its summary and continues straight into the response. Setting `pause_after_compaction` to `true` on the `compact_20260112` edit changes that: the API stops once the summary has been generated. The default is `false`. In Python:

```python
context_management={
    "edits": [{"type": "compact_20260112", "pause_after_compaction": True}]
}
```

During that pause the application can add content blocks before the response goes on. Preserved recent messages are one use, which covers the router error text. Instruction-oriented messages, such as a reminder of the troubleshooting order, are another.